Volunteers sign up at a food bank by writing a few lines about themselves. The coordinator's Ruby app needs a name, an email address and a yes-or-no on driving. The developer described those fields in a prompt paragraph, and the driving answer arrives as "yes", "true" or "sure" depending on the message.

Structured outputs make Claude's response follow a schema, and in the Claude Ruby SDK the schema is a class. It subclasses `Anthropic::BaseModel`, and each field is declared with `required`, a symbol and a type:

```ruby
class Volunteer < Anthropic::BaseModel
  required :name, String
  required :email, String
  required :can_drive, Anthropic::Boolean
end
```

Text fields use Ruby's `String`. A true-or-false field uses the SDK's `Anthropic::Boolean`. Passing the class to `client.messages.create` as `output_config: { format: Volunteer }` lets the SDK derive a JSON schema from these declarations, so `can_drive` is requested as a boolean.